**Q: What should we settle before piloting Claude with our sales team?**

Anthropic's guide "Building an AI-native revenue organization," published September 15, 2026, lists five setup decisions to make before the pilot: owners, connectors, IT and security, success metrics, and spend visibility. In the guide's three-phase rollout plan, set up comes first, followed by pilot and then scale. Some of these decisions match points Anthropic raises when introducing the guide. It says revenue leaders report having no visibility into usage and spend, and it argues that the value a sales organization gets from Claude depends on which systems Claude can read and write and on the access and controls Claude has.